The Public Holdings connector for Claude, which brings a user's Public investment portfolio into Claude, lists 24 tools on its Claude marketplace page. One of them is `check_setup`. The remaining 23 share a naming pattern: each begins with the prefix `get_`, as in `get_accounts`, `get_portfolio`, `get_quotes` and `get_tax_lots`.